Tool name validation in a Model Context Protocol (MCP) client means checking the names of a server's tools against the format that MCP specifies. A client, such as the Python MCP tutorial client, can perform this check. The practice comes with a condition on the client's side: a tool name that conforms to the specified format should not fail validation by an MCP client.